**Q: My understanding is that when something is out of stock, the commerce-agents shopping agent quietly swaps in the nearest alternative. True?**

That is mistaken. The `search-discovery` skill in Anthropic's `anthropics/commerce-agents` repository tells the shopping agent to be open about both halves of the situation. An item the store cannot supply right now is shown as unavailable. Whatever the agent offers in its place is introduced as a stand-in, meaning the customer is told it is a substitute.

The skill's wording is: "Show an item the store cannot supply right now as unavailable, and introduce whatever you offer in its place as a stand-in." A search that came back empty or sold out is one of the situations the skill's description says it covers.